**What should disqualify a customer on compliance grounds before sales pitches Linked billing?**

*I'm drafting the qualification checklist.*

Three needs rule it out. Don't offer Linked billing, the Claude Platform OAuth beta that charges your app's Claude API usage to a customer's own Claude organization, when that usage requires HIPAA, FERPA, or customer-managed encryption key coverage.

Paying for a request doesn't bring the customer's arrangements along, because the request still runs in your organization. Four of their settings have no effect on it: zero data retention (ZDR), a business associate agreement (BAA), customer-managed encryption keys (CMEK), and their IP allowlist. Your organization's data retention and encryption keys are the ones in force.